**How much of each change does Replay Theater actually show me? I asked Claude for a big rewrite and only saw a few lines.**

That is the intended limit. Replay Theater, the Claude Code mod in the anthropics/claude-code-playground repository that steps through the file edits Claude made in the last turn, shows up to 12 diff lines per step. Whatever doesn't fit is summarized as "… N more lines", where N is the number left out.

The diff also drops most unchanged text. An unchanged line appears only when it sits next to a change, and wherever a run of lines has been skipped, the pane prints "⋯" in its place.